Why would an Owner rotate **Beta tokens** that nobody saw leak? In Claude Enterprise's response for research preview MCP tunnels, one kind of exposure makes every tunnel's Beta token count as exposed. The Owner rotates each of them once the active keys have been revoked, accepts that tunnel clients using those tokens disconnect, and contacts the Anthropic account team. The exposure that sets this off is a Tunnels API key that could have been exposed.